Enterprise Admin API keys authenticate user management requests for Claude Enterprise (claude.ai) organizations in the Admin API. A key carries scopes, and it must hold the one that matches the request, such as `read:members` for listing members. With cURL, the key travels in the `x-api-key` header, accompanied by `anthropic-version`:

```bash
curl https://api.anthropic.com/v1/organizations/users \
  -H "x-api-key: $ANTHROPIC_API_KEY" \
  -H "anthropic-version: <API version>"
```

Replace the placeholder with the API version you target.